**Keeping test output and logs out of the main conversation**

A full test run, a large log file, or a batch of fetched documentation can use up much of a Claude Code conversation's context when only a short summary matters. You can have that bulk land somewhere else by asking, for example:

```text
Use a subagent to run the test suite and report only the failing tests with their error messages
```

The long output stays with the worker, and a summary of what is relevant comes back. Isolating high-volume operations this way ranks among the most effective uses of subagents, the assistants that work in a separate context window.